**What do I need to set on `FileListParams` to see the files a particular Claude Managed Agents session has? Anything about timing I should know?**

Set two things on the builder: the session ID as the scope, and the beta `managed-agents-2026-04-01`. Then iterate with `autoPager()`. Using the Anthropic Java SDK:

```java
var page = client.beta().files().list(FileListParams.builder()
    .scopeId(session.id())
    .addBeta("managed-agents-2026-04-01")
    .build());
for (var entry : page.autoPager()) {
    System.out.println(entry.id() + " " + entry.filename());
}
```

On timing, output files can take a few seconds to be listed after the session goes idle, so a listing made at that very moment may be missing some of them. Expect the files you mounted to show up in this list too, alongside the session's outputs.